The Model Hardware Standard (MHS) shortens integration work, according to Anthropic. The company says that work which usually takes weeks or months is cut to hours or minutes. MHS is a shared specification for AI agents to safely operate physical devices such as lab and manufacturing instruments, and Anthropic made this claim in the Claude changelog entry of Aug 27, 2026 that announced the research preview.